The `Anthropic\Lib\Attributes\Constrained` class supplies the `#[Constrained]` attribute in the Claude PHP SDK. It sits directly above a property of a structured outputs model (a class from which the SDK derives the JSON schema that Claude's response follows) and takes named arguments, one per constraint. Several arguments can share one attribute:

```php
use Anthropic\Lib\Attributes\Constrained;

#[Constrained(description: 'Age in years', minimum: 0, maximum: 150)]
public int $age;
```

The arguments are not all handled alike. Here `description` is sent in the schema, whereas the SDK itself validates `minimum` and `maximum` against the response.